Six skills cover writing an eval set, scoring an agent on one, answering data questions, setting up metrics, guiding a demo and providing shared commands. In that order they are `eval-generation`, `accuracy-check`, `analytics-ask`, `analytics-build`, `analytics-demo` and `analytics-toolkit`. All six are included in Analytics Agent, the plugin Atlan lists in the Claude marketplace.